The engineering lead at a game studio wants to pause all of the studio's agents from using outside tool servers during a tooling overhaul. Her plan is to edit each agent definition by hand and strip out the server entries.

There is an organization-wide switch instead. Claude Managed Agents (beta) reaches those servers through the MCP connector, which links agents to Model Context Protocol servers, and an organization admin can turn the connector off in the Claude Console. Amazon Bedrock does not offer this Console setting.

She should warn her developers about the effects. While the connector is off, creating a session for an agent with MCP servers fails, as do updating a session to add an MCP server and validating an MCP OAuth credential in a vault. Sessions already in progress keep going without their MCP tools.